"Secure the Advantage: A CISO's Guide to Agentic AI", an Anthropic webinar, teaches a mental model for evaluating agentic use cases. Under this model a security leader breaks a request down into specific actions, scopes and blast radii, which are parts that can be reasoned about. Anthropic contrasts the approach with treating the request as a binary "AI yes or no" decision.